**Shouldn't the agent's answer come back from `Send`?**

*I expected request/response: post a message to my Claude Managed Agents session from Go, read the reply off the return value.*

The reply is read from the event stream instead. `client.Beta.Sessions.Events.Send`, part of the Go SDK's beta API, returns a result and an error, and the streaming pattern throws the result away while checking the error inline:

```go
// params is an anthropic.BetaSessionEventSendParams
if _, err := client.Beta.Sessions.Events.Send(ctx, session.ID, params); err != nil {
    panic(err)
}
```

For the agent's words, open a stream with `client.Beta.Sessions.Events.StreamEvents` before this call, since it delivers only events that occur after opening. Loop with `stream.Next()`, switch on `stream.Current().AsAny().(type)`, and print `block.Text` for each block in `event.Content` of an `anthropic.BetaManagedAgentsAgentMessageEvent`.